**Reviewing a pull request for our Claude API refusal handler. It tries (a) no token, (b) original messages with the token, (c) a continuation. Approve?**

Request changes, because the order is backwards. With fallback credit (beta, header `fallback-credit-2026-07-01`), the token from a refusal gets a retry on another model billed at cache read prices, so the attempt without it belongs last. Move down this list only after a 400 error:

1. The original messages plus a continuation of the partial response, with the token.
2. The original messages unchanged, with the token.
3. The original messages with no token, which gives up the credit and goes through at the normal price.

The handler also needs a guard that leaves out step 3 when server tools ran during the refused request, since a tokenless retry would run them again.